**After refreshing tokens with Sign in with Claude, my validator rejects the new ID token because `nonce` is missing. Is something broken?**

Nothing is broken. When signing in with Claude (a Beta Service, so behavior can change), a refresh returns an ID token if the refresh's scopes include `openid`. That ID token, the signed JWT that identifies the person, has fewer claims than the one from sign-in. It keeps the same `sub`, the stable identifier for the person's Claude account within your OAuth app. It omits `nonce`, `auth_time`, `email_verified`, and `amr`.

Change your validator so that it doesn't check `nonce` on an ID token that came from a refresh, and don't expect the other three claims to appear there either.